**Ways to give Claude Code a credential**

Claude Code needs a credential for its requests, and a developer can supply one in several ways. Putting a key or token string in the environment uses a credential variable, either `ANTHROPIC_API_KEY` or `ANTHROPIC_AUTH_TOKEN`. Adding an entry to a settings file is another route, through `apiKeyHelper`. Signing in is a third, known as OAuth login. One combination is ruled out: when managed settings include `forceLoginMethod` or `forceLoginOrgUUID`, they cannot coexist with either variable or with `apiKeyHelper`. Running `/status` shows `Auth token`, `API key` or `Login method` lines that indicate which credential a session has.